Out of habit, a firmware developer named Dmitri starts his tools as administrator. His teammates reach the lab server from Claude Desktop on Windows without trouble, while his connection fails with "Ask your IT team to fix the configured SSH program".

His company uses a per-user OpenSSH client, an SSH program under each user's `AppData\Local` folder named by `sshClientPath` (Claude Desktop 4.4212.0 or later). That client makes the connection only when Claude Desktop runs without administrator rights. The app has those rights in three definite cases: when it is started as administrator, when it runs under the built-in Administrator account, and when an administrator uses a device with User Account Control turned off. It can also have them when a service, a scheduled task, or an SSH session starts it.

Dmitri quits Claude Desktop, opens it normally, and checks that neither of the other definite cases applies to his PC.